**Three questions, three different calls**

An analytics event covered by existing privacy policy categories is marked ✅ Fine. New data collection is marked ⚠️ Needs a PIA (privacy impact assessment), with a note that it usually takes a day. A request to "train on customer data" gets 🛑 Hold, because the customer agreement's terms on data use should be pulled before anyone promises the idea to the customer. These are illustrative replies, given as examples of each verdict in `is-this-a-problem`, a skill in the product-legal plugin of Anthropic's claude-for-legal GitHub repository.